**My manager wants metrics showing that our Claude Code eval suite in CI is worth it. What should I report?**

Claude Academy's AI-native SDLC playbook names two leading indicators and one lagging indicator for continuous evals, the suite of test tasks that reruns when the agent's configuration changes. The first leading indicator is the eval pass rate over time, which the suite reports on every run. The second is how long a production incident takes to become a permanent eval. For the lagging indicator, compare the regressions caught in CI with the regressions found in production, derived from your incident tracker.